To roll out Claude Desktop on 3P with the Claude API through MDM, an administrator needs a `.mobileconfig` file for macOS or a `.reg` file for Windows. The app can generate either one on an evaluation device. The administrator picks **Claude API** as the **Inference provider** under **Connection**, chooses the **Credential kind** that fits the authentication approach, and clicks **Export**. All of these controls are in the in-app configuration window, reached through **Developer > Configure Third-Party Inference…**.